With a new, empty Google Cloud project ready, a developer at a brewery-inventory software company needs to connect it to the company's Anthropic organization. The goal is to offer Enterprise Frontier Safeguards (EFS), the beta (Preview) feature on Claude models on Google Cloud (Google managed) that keeps retained prompts and responses in the company's own bucket.

The connection is made in the Verification Portal at portal.anthropic.com. First, the developer confirms which Anthropic organization is signed in, because a platform can't unlink a project on its own. Then:

1. Open **Linked accounts** and click **Link account**.
2. Choose **Google Cloud** and type the project ID.
3. Run the gcloud commands that the portal displays, then click **I've granted access**.
4. Pick **Customer use** and click **Verify**.

The same steps are repeated for any other project in the setup, such as one holding the buckets or key.